A reporting script written by Tomás, an integration developer, labels each of Claude's Slack conversations as "whole Grid" or "single workspace" by checking the first letter of an identifier. One long-established workspace keeps landing in the Grid column.

His input is the Compliance API's List remote sessions response (`GET /v1/compliance/apps/sessions/remote`), which covers Cowork sessions running in Anthropic-managed cloud environments. For Claude Tag sessions started in Slack, `slack.workspace_id` holds either a workspace identifier like `T0123ABCD` or a Slack Enterprise Grid identifier like `E0123ABCD`. The examples suggest a simple rule, but the rule is unsafe: some older Slack workspace identifiers also begin with `E`. A leading `E` does not prove that the value names a Grid.

Tomás can drop the prefix test and compare the full value against a list of his company's known workspace and Grid identifiers, while also handling null, which appears when neither identifier is recorded.